**The interactive persona artifact that Claude creates**

An interactive persona artifact is Claude's output for a customer persona task. To build it, Claude analyzes Intercom conversations, HubSpot deal notes, interview transcripts and survey responses and identifies behavioral segments, meaning groups of customers who act in similar ways. Inside the artifact, users switch between personas and click through journey stages that run from first contact to daily use. Each stage shows specific pain points alongside actual customer quotes.